**Our JWT middleware accepts RS256 and HS256 by default. Can I leave that alone for Claude Tag, and where do I get the public key?**

Change it. Claude Tag identity tokens for Federated agent access are verified with ES256 only, so reject every other `alg`, including `none`.

The keys come from Anthropic's JSON Web Key Set (JWKS) at `https://identity.anthropic.com/agents/jwks.json`, which is public and needs no authentication. Because the signing keys rotate, don't pin a single one. Select the key by the token's `kid` header, and refetch the JWKS on an unknown `kid` before rejecting. A valid signature shows only that Anthropic issued the token, so you still need to check the subject to tie it to your organization.